The organization role of an account determines which organization webhook requests (beta on the Claude API) it can make with a personal key, a service account key, or an `org:admin` token that isn't scoped to a non-default workspace. The `developer` and `admin` roles can both list and get webhook endpoints, the URLs that receive events about the organization. Creating, updating or deleting an endpoint requires `admin`, and so does replacing a signing secret.